Running Claude as part of a continuous integration (CI) pipeline is possible on both GitHub and GitLab, and Claude Code has one integration for each. On GitLab, the one to pick is GitLab CI/CD. On GitHub, it is GitHub Actions, which fits jobs such as triaging issues, reviewing PRs automatically and carrying out maintenance on a schedule.